A facilities coordinator has not found time to dig out the shop drawing, and the plant has never agreed what counts as a good or bad machine score. He asks whether the morning report is usable anyway.

The `daily-production-report` skill in Anthropic's Claude for Manufacturing plugin covers both gaps. Its floor view draws each machine's OEE (built from availability, performance and quality), its availability and its downtime on a schematic of the floor. Without a floor layout, the report carries one line saying none is on file and how to set one up. Nothing else changes.

The schematic's colours follow the `OEE thresholds` line in the plant's profile. Until the plant confirms thresholds, the defaults are used and labelled, with the legend saying so. When the coordinator attaches a floor plan, Claude runs the setup turn and asks for a yes per area.